**One registration request for both clouds**

Amazon S3 and Google Cloud Storage buckets are registered with the same request, differing in `provider_config`: the `aws` form for S3, the `gcp` form for Cloud Storage. What ties the bucket to a customer is their user profile ID, passed like this in Python:

```python
user_profile_id="uprof_011CZkZCu8hGbp5mYRQgUmz9"
```

C# and Go name the field `UserProfileID`, PHP uses `userProfileID`, and Java uses `userProfileId`. For Enterprise Frontier Safeguards (EFS) on Claude Platform, the Admin API endpoint that receives this request is:

```
POST /v1/organizations/external_storage
```